**Setting a cost limit for an agent that fans out**

*Asked by a team lead:* We cap what a task may cost on the Claude API. We're adding concurrent subagents, and I planned to apply the cap to the main agent only, since caching should make the subagents nearly free.

*Reply:* Apply the cap to the main agent and its subagents together. Subagents, which are separate requests that each handle one independent subtask, can add cost because every one of them reads its own context. Caching won't help the way you expect either: requests sent at the same moment don't share a prompt cache. Measure the spend of the whole configuration against your limit.